**Besides the arrows, what summary info will I see when the TRES plugin diagrams a transaction for me?**

The tres-tx-story skill in the TRES Finance plugin for Claude Code puts a one-line header above the diagram. It begins with a shortened transaction hash in a monospace hash pill, then lists the chain, date, function name and a success mark:

```
[hash-pill: 0xABCD...1234]   Chain · Date · function() · ✓ success
```

Below the diagram is a three-column grid of stat cards: total sent in red, total received in green and gas paid in orange. Values are kept under 12 characters, in formats such as `−$272,910`, `264K LP` or `0.127 ETH`. When several assets are involved, a sublabel gives the token breakdown.